**Is the cap of 128 simultaneous workflow agents for the whole self-hosted deployment, or for each machine?**

It's counted per server. In self-hosted Claude Managed Agents, every server runs up to 128 workflow agents at once, meaning agents started by a dynamic workflow script (dynamic workflows are in beta). The same server also runs up to 128 other turns in addition to those.

The number has a condition attached: it describes a server whose `scheduler.max_concurrent_turns` setting has its default value. Before you plan capacity around 128, check whether anyone has changed that setting. Separate settings control how many agents work at once within runs: `workflows.max_live_threads_per_run` for each new run and `workflows.max_live_threads` for all of a session's runs.